**What does Claude's Marketing plugin actually cover? I assumed it was just a copywriting helper.**

Copywriting is only part of it. The Marketing plugin for Claude helps you create content, plan campaigns, and analyze performance across marketing channels. It also helps maintain a consistent brand voice, track competitors, and report on what's working. Two of its commands show the range: `/campaign-plan` generates a full campaign brief, and `/draft-content` drafts pieces such as blog posts and email newsletters. If an admin manages plugins for you, the Marketing plugin may not be available to you yet.